# Worked example: asking Claude about charts in a long PDF

An analyst has two PDFs: a 340-page annual report and a 1,200-page archive of earlier reports. She wants Claude to explain a revenue chart in the first and to summarize part of the second.

**Attaching the report.** She clicks "+" in the lower left corner of the chat box, selects "Add files or photos," chooses the report on her device and clicks "Open."

**The chart question.** At 340 pages, the report falls in the range of 101 to 1000 pages, where Claude processes text only and doesn't analyze visual elements. Claude handles both text and visuals, including charts, images and graphics, only in PDFs of 100 pages or fewer. She therefore saves the 30-page financial chapter as its own PDF and uploads that.

**Pointing to the page.** The chart sits on a page whose footer reads 112, while her PDF viewer shows it as page 9 of the new file. The number to give Claude is the viewer's number, not the one printed on the document, so she writes: "Explain the revenue chart on page 9."

**The archive.** Uploading the 1,200-page file returns an "Uploaded file is too large" error, because PDFs over 1000 pages can't be uploaded. Dividing a larger file into smaller sections is the suggested way to stay within limits. She splits the archive into two 600-page PDFs. Claude will process the text of each but not the visuals, which is enough for a summary of the written content.